# Proof Key for Code Exchange in Zoom OAuth

OAuth distinguishes confidential clients, such as backend servers, which can keep secrets, from public clients, which cannot. Proof Key for Code Exchange (PKCE) exists for the second group. The `zoom-oauth` skill in the partner-built Zoom plugin, published in `anthropics/knowledge-work-plugins`, names four kinds of client that should use it and gives a reason for each. A mobile app has no secure place for the client secret. A single page app exposes its JavaScript to users. A desktop app ships a binary that can be decompiled. A client-side Meeting SDK app runs on the user's own device. Backend servers can hold secrets, so for them the skill calls PKCE optional, while adding that it still increases security.

The mechanism rests on two values. First the client creates a random string, the `code_verifier`. From it the client derives the `code_challenge`, defined as `SHA256(verifier)`. The challenge accompanies the request to `/authorize`, which yields an authorization code. The verifier is sent afterward, with the request to `/token`. Zoom hashes it with SHA256, confirms that the result equals the challenge, and only then returns the access token.

In the skill's Node.js example, both values come from the `crypto` module. The verifier is 32 random bytes encoded as base64url, and the challenge is its SHA-256 digest in the same encoding:

```javascript
const crypto = require('crypto');

function generatePKCE() {
  const verifier = crypto.randomBytes(32).toString('base64url');
  const challenge = crypto.createHash('sha256').update(verifier).digest('base64url');
  return { verifier, challenge };
}
```